Custom headers, trace export, and log export each deserve a review when you move self-hosted Claude Managed Agents from 0.18.0. For custom headers, the way that `inference.headers` names are read has changed. For traces, a server that exports them passes on the caller's `tracestate` together with `traceparent`. For logs, `OTEL_LOGS_EXPORTER` takes effect, although 0.18.0 pays no attention to it. All three behaviors belong to release 0.20.0.